Dropping a thinking block because of account standing is something the Claude API can do when a conversation carries reasoning that another account generated. A thinking block holds Claude's reasoning from an earlier turn. If the account that produced it is no longer in good standing, the API can discard the block, and the request still completes with an answer that doesn't use that reasoning. This applies to requests to Claude Fable and Claude Mythos models, Claude Opus 5.6, Claude Opus 5.5, Claude Opus 5, Claude Sonnet 5.6, Claude Sonnet 5.5, and Claude Haiku 5.5.